**Q: How can I get a list of everyone who's in our organization through Claude's Compliance API?**

Call the List organization users endpoint of the Claude Compliance API. It is a GET request to `/v1/compliance/organizations/{org_uuid}/users`, where `{org_uuid}` is replaced by your organization's UUID. The endpoint returns the current user members of that organization.

```bash
curl https://api.anthropic.com/v1/compliance/organizations/$ORG_UUID/users \
    -H 'anthropic-version: 2026-10-21' \
    -H "Authorization: Bearer $ANTHROPIC_COMPLIANCE_API_KEY"
```

Members arrive in a `data` array, and each entry carries the person's ID, account creation timestamp, email, full name and built-in role. When `has_more` is `true`, more members exist beyond the ones in that response, and you fetch them with the `next_page` token.